**Q: I'm moving Python code from the Claude API to Claude Models on Google Cloud (Google managed). How does the Anthropic SDK client authenticate there?**

It uses Google Cloud credentials, specifically Application Default Credentials. Depending on your environment, setting them up might take this gcloud CLI command:

```bash
gcloud auth application-default login
```

With the credentials in place, the Python client is built from a project ID and a region, and no credential appears in the constructor call:

```python
from anthropic import AnthropicVertex

client = AnthropicVertex(project_id="MY_PROJECT_ID", region="global")
```

The credentials must belong to an identity whose IAM role includes `aiplatform.endpoints.predict`, for example Agent Platform User (`roles/aiplatform.user`).